A university running Claude may want to access audit logs, buy and manage seats, configure custom controls for data retention, manage settings for user feedback, or turn off public projects. Each of these tasks has a matching administrative feature. Together they belong to the set of administrative features that Admins, Owners, and Primary Owners should get to know in Claude for Education.